Two logistics firms have merged, one building on AWS and the other on Google Cloud. A developer is asked to build one console where dispatchers can look up, list, adjust, shelve and remove agent conversations, and she first needs to know where those actions are offered.

They are the session operations of Claude Managed Agents: retrieve, list, update, archive and delete. They are offered on four platforms:

- Claude API
- Amazon Bedrock
- Claude Platform on AWS
- Claude Models on Google Cloud (Anthropic managed)

The status is beta on all four, and the feature's beta header is `managed-agents-2026-04-01`. In the Python SDK the calls sit under the beta namespace, as in `client.beta.sessions.retrieve(session.id)` for reading one session. Both halves of the merged company are covered, and her project plan records the dependency as a beta feature on each platform.